An administrator at a harbor pilots' association has to prepare slides for the annual meeting. She wants a look that suggests the sea, stays quiet, and still reads as businesslike in front of the members.

One ready-made option is Ocean Depths, a theme in the theme-factory skill of Anthropic's anthropics/skills repository on GitHub. A skill is a folder of instructions, scripts and resources that Claude loads dynamically for specialized tasks. The theme's own file calls it "A professional and calming maritime theme that evokes the serenity of deep ocean waters," which covers all three of her wishes: maritime, calming and professional.

To read the definition, she opens this path in the repository:

```
skills/theme-factory/themes/ocean-depths.md
```

That file gives the Ocean Depths color palette, its typography, and the kinds of content that it suits best.